**Reaching Claude through a cloud provider**

A team that wants to call Claude through AWS, Google Cloud or Microsoft rather than through the direct Claude API can still send a Messages API request. What changes from platform to platform is the address and the credentials, and on the Google-managed Google Cloud option also the places where the model and the API version are given. The platforms with curl examples include Microsoft Foundry, Claude Platform on AWS, and two Google Cloud options, one Anthropic managed and one Google managed. The operation in all of these cases is the beta Create a Message endpoint.